**Q: What do "active modules" and "risk posture" control in the corporate-legal practice profile?**

In the corporate-legal plugin of Anthropic's anthropics/claude-for-legal repository, active modules records which of four practice areas are switched on: M&A, Board & Secretary, Public Company and Entity Management. Turning a module on or off changes which skills prompt for setup. For example, the `/corporate-legal:customize` skill says that after the Public Company module is turned on, the user will be prompted for a reporting calendar and disclosure controls the next time anything in that area is run.

Risk posture takes one of three values: conservative, middle or aggressive. It bears on diligence materiality and on disclosure schedule scope. Both settings can be changed through `/corporate-legal:customize`.